`POST /api/v2/spaces` creates a Confluence Cloud space, per the confluence-api skill in Anthropic's claude-tag-plugins repository. Its body is:

```
{"name","key","alias","description":{"representation":"plain"|"view","value"},"roleAssignments":[...]}
```

Under `/api/v2/spaces/{id}/`, `labels` returns space labels and `content/labels` returns labels used on content in the space. `properties` holds arbitrary JSON and accepts GET and POST, `operations` gives permitted operations, and `permissions` gives space permission grants. `GET /api/v2/space-roles` lists the available space roles.